Details change from one incident to the next, but the shape of an investigation tends to repeat. For that reason one file in Anthropic's On-Call Kit walks through a whole fictional case in journal form: a webhook announcing deploy status stops delivering while deploys keep landing. The write-up moves through the symptom, the checks, a detour, the root cause and the verification. It appears in the deploy-rollout triage reference, `skills/triage/references/deploy-rollout.md`, in the anthropics/oncall-kit repository on GitHub.